The pushed authorization request (PAR), token and revocation endpoints of Claude Platform OAuth (beta) accept a body in either JSON or form encoding (`application/x-www-form-urlencoded`), and the `Content-Type` header must match the format chosen. Client credentials go in that body. `auth.claude.com` rejects credentials placed in a URL query string, and it reads none from an HTTP Basic `Authorization` header. The PAR endpoint can also refuse a request that carries such a header.